The field `error.details.error_code` in a Claude Messages API error response identifies a 429 caused by a ramp limit, the cap on how fast an organization's token usage on a model can grow. The relevant fragment looks like this:

```json
{
  "error": {
    "details": {
      "error_code": "ramp_limit_exceeded"
    }
  }
}
```

The check is needed because a ramp limit 429 and a rate limit 429 have the same error type, `rate_limit_error`. The message of a ramp limit error usually states three values: the current ramp limit, the step (how far usage may exceed its recent peak each minute), and the rate limit.